The secure sign-in form (where Claude asks users to enter sign-in details in the built-in browser or Claude in Chrome) and sign-in codes (where Claude finds a one-time code in a connected app for the user to approve) are unavailable in some organizations. Among them are organizations that have enabled HIPAA, zero data retention, or customer-managed encryption keys. These three are examples, so other organizations can lack the two features as well.